**Field reference: what to read in a failed Compliance API response**

The Claude Compliance API reports failures in the standard Claude API error format. Each part of the response answers a different question.

**HTTP status code.** Always non-2xx on failure. It is part of the API contract and is the first value to match.

**`error.type`.** One of the two members of the `error` object in the JSON body. It is also contractual, and together with the status it identifies the error.

**`error.message`.** The other member, a readable explanation. Some messages carry specifics, such as the missing-scope `permission_error`:

```json
{
  "error": {
    "type": "permission_error",
    "message": "Missing required scopes. Got: ['read:compliance_activities'] Needed one of: ['read:compliance_user_data', 'read:org_audit']"
  }
}
```

The list after `Got:` is what the key holds, and the list after `Needed one of:` is what the request would accept.

**`error.details.error_code`.** Present on some responses only. A few errors share a status and a type, and this code separates them when it appears. Without it, the message is what tells them apart.

**`request-id` (response header).** Its value goes into any escalation to support. It arrives as a header, so a client that keeps only the JSON body loses it.

**`retry-after` (response header).** On a 429 Too Many Requests, the number of seconds to wait before retrying.

**`x-should-retry` (response header).** Must be consulted before retrying a 500 Internal Server Error. For 502, 503, 504 and 529, a value of `false` rules the retry out.